Page text can be edited before Claude reads it, and a call can be refused from hook code. Both are possible in the beta browser toolset of the Anthropic Python and TypeScript SDKs once a driver overrides `execute`. Code placed after the parent's `execute` call holds the result, so it can redact what `get_page_text` returned, for example. For a refusal, raise in Python or throw in TypeScript, using `ToolError`.